Deflecting a ticket, surfacing a lead, and cutting the time a task takes are three things an AI agent could do at particular steps of a workflow that is already running. Finding those steps is the opportunity that Anthropic's Atlassian case study identifies. The pool is large: customers run "billions, with a B, of workflows in Jira and Confluence," in the words of Atlassian's Head of AI, Sherif Mansour.